**Skip all approvals** is a permission mode that a thread never starts in. In Claude Desktop on third-party (3P), a thread is a project task that Claude launches from a project chat, and it normally takes the permission mode that the project chat has. **Skip all approvals** is the one mode it doesn't inherit at its start. When a thread raises an approval prompt, the user alone answers it; Claude in the project chat does not.